**Tidier than an if/elif ladder?**

*My Python event handler for Claude Managed Agents has become a pile of `elif` lines that test both the event type and the permission. How would you structure it?*

Nest two `match` statements. The outer one switches on `event.type`, and the inner one, inside the custom tool case, switches on `event.evaluated_permission`, the field that tells you whether the call may run:

```python
for event in stream:
    match event.type:
        case "agent.custom_tool_use":
            match event.evaluated_permission:
                case "allow":
                    ...  # run the tool, send user.custom_tool_result
                case "ask":
                    ...  # get a decision, send user.tool_confirmation,
                         # then run the tool and send the result if approved
        case "session.status_idle" if event.stop_reason.type != "requires_action":
            break
```

Two inner cases are enough. You can leave deny out, because the server answers a denied call itself. This shape covers custom tools only, so built-in and MCP tools need their own `ask` branch for `agent.tool_use` and `agent.mcp_tool_use` events.